You install each release of self-hosted Claude Managed Agents yourself, which raises the question of where to find operating guidance for the version you have. Look in the archive of that release. Each archive includes an operator guide for its own version, so a newer release arrives with its own guide. The file name to look for is `operator-guide.md`.